**My understanding is that the `planning-goals` skill in anthropics/commerce-agents caps a plan at eight steps and weights the budget instead of dividing it evenly. Is that right?**

Yes on both counts. The skill, used by the repository's shopping agent, tells Claude to cut the goal into three to eight steps. The cuts follow the lines the customer will work in, such as a day, a person, a room or a phase, and each step is labeled in the customer's own words. When the customer states a budget, Claude is to split it across the steps in round numbers and show that split. The larger shares go to the steps that carry the goal.